**How the API answers an under-privileged Terraform credential**

Suppose a person loses the organization admin role while their login still holds `org:admin`, or the Anthropic Terraform provider is given a federation profile or login without that scope. On the Claude API, requests for service accounts, workspace service accounts and federation resources then don't produce an explicit permission refusal, which is what an API key would receive. For these logins and federation profiles, the API's reply is "not found".